**Support ticket: three old prompting tricks on Claude Opus 5.5**

*Customer writes:* Our invoice parser forces JSON by ending the conversation with an `assistant` message containing `{`, sets `top_p` to 1, and lists `"DONE"` in `stop_sequences`. We use API version `2023-06-01`. On Claude Opus 5.5 it fails. What should change?

*Support replies:*

**Remove the final `assistant` message.** Starting Claude's reply for it is called prefill, and Claude 4.6 and later models and Claude Mythos Preview reject it. Other models, such as Claude Haiku 4.5, do serve a prefilled request, but the API turns thinking off when it does.

**Ask for JSON with `output_config.format`.** It works together with thinking. The text block then holds the JSON and nothing else, so Claude does its working in thinking, and your parser has no commentary to strip.

**Drop `top_p` or set it to exactly 0.99.** On `2023-06-01`, Claude 4.7 and later models and Claude Mythos Preview take only `temperature` 1 and `top_p` 0.99, and no `top_k`. The field's description allows 0.99 or more, yet a `top_p` of 1 returns a 400 error on Claude 4.7 and later models, including Opus 5.5.

**Know where `"DONE"` can fire.** Claude Opus 5.5 uses adaptive thinking by default, and the API looks for stop sequences only outside thinking. If Claude writes `DONE` while reasoning about an invoice, the response carries on. For the same reason, a stop sequence can't be used to cut thinking short.